**Q: So I keep running into support bots that just hand me a help article and wish me luck. Was fixing that actually the reason Decagon got started?**

That matches the problem Decagon's CTO and co-founder, Ashwin Sreenivas, described in Anthropic's case study on the company. "Most automated solutions either point you to a generic help article or give you a list of steps to follow," he said, adding that even recent AI-powered tools feel impersonal and put the burden on the customer to do all the work. Sreenivas said Decagon saw an opportunity to create something that truly acts like a skilled support agent, one that understands the customer's specific situation and takes care of everything. Decagon builds those support agents with Claude.